A support engineer at an interior design studio gets a ticket about a mood-board upload to Claude that was refused. The studio screens prompts through its own server, but it is set to let requests through on failure and doesn't check files.

A refusal is still possible. The studio uses Inference hooks, the Claude Enterprise feature that asks an AI security server for allow or deny verdicts, with file checks available in beta. Under **Failure handling**, **Block the request** normally refuses a file and **Allow the request** lets it proceed. In some failures, though, a file can be refused under either setting, even with file checks off.

An exception runs the other way too. If Anthropic can't read whether the organization may use Inference hooks, a file proceeds unchecked under **Block the request**, and the organization's size limit doesn't apply.